**Troubleshooting MCP servers and tool results in the Claude Agent SDK for TypeScript**

MCP (Model Context Protocol) servers supply tools to a session. These entries cover four common points of confusion for host applications.

**A server appears under `added` although it never connected.** Version 0.3.257 changed `mcp_set_servers` so that a server whose connection attempt throws is listed under `added` as well as under `errors`. The server also gets a `failed` row in `mcp_status`. Presence in `added` is therefore not proof of a working connection, and the host should check `errors` or `mcp_status`.

**One SDK-hosted server needs a different time limit from the rest.** `MCP_TOOL_TIMEOUT` does not have to change for every server. Version 0.3.248 added a per-server `timeout` for SDK-hosted MCP servers:

```ts
createSdkMcpServer({ timeout })
```

The value overrides `MCP_TOOL_TIMEOUT` for that server's tool calls.

**The host extracts file references from result text.** That parsing became unnecessary in 0.3.257, which added `tool_use_result.resourceLinks` to user messages carrying MCP tool results. The field holds the `resource_link` blocks that the tool returned, so the host can render the returned files directly.

**The tool call moved to the background, and the host needs its files.** An MCP tool call can be auto-backgrounded. For such a call that completed, 0.3.257 added an optional `resource_links` field to the `task_notification` message, listing the files that the call returned by reference. The host joins the notification to the original call through `tool_use_id`. The spelling differs between the two places: `resourceLinks` on `tool_use_result`, and `resource_links` on `task_notification`.